**`code_execution_result` fields**

A `code_execution_result` block holds the output of a run of the code execution tool in the beta Claude Messages API (`POST /v1/messages`). `stdout` and `stderr` are strings, `return_code` is a number, and `content` is an array of `code_execution_output` blocks, each with a `file_id` string.

```json
{
  "type": "code_execution_result",
  "stdout": "...",
  "stderr": "",
  "return_code": 0,
  "content": [{"type": "code_execution_output", "file_id": "..."}]
}
```